# Troubleshooting: retries, timeouts and redirects on an early Anthropic Python SDK

These entries apply to projects pinned to a 2023 or January 2024 release of the Anthropic Python SDK (anthropic-sdk-python). Check the installed version against the release that introduced each behavior.

**A 408 Request Timeout response is not retried.** The client began retrying on 408 in version 0.3.14, released 2023-10-11. A version such as 0.3.13 predates that change.

**A `retry-after` header that holds a date is not handled.** This response header tells a client when to try again. Handling of the date format was also added in 0.3.14.

**Retries do not back off exponentially.** Exponential backoff means that the wait grows by a multiple after each failed attempt. The client's retry behavior was adjusted to this pattern in version 0.6.0 on 2023-11-08, so 0.3.14 through 0.5.0 retry on 408 but come before the backoff change.

**There is no way to set one timeout for a whole client.** A default timeout for clients became settable in version 0.3.10 (2023-08-16).

**A method does not take an `httpx.Timeout` object.** `httpx` is a Python HTTP library, and `httpx.Timeout` is its timeout type. Passing one to a method's timeout argument was supported starting in 0.6.0. Versions 0.3.10 through 0.5.0 have the client-level default but predate this per-method support.

**Redirect responses are not followed.** Version 0.12.0, released 2024-01-25, enabled following redirects by default. Of the behaviors listed here it was the last to arrive, so 0.12.0 was the first release to come after all six changes.